**`/cd` in Claude Code**

`/cd <path>` moves the current Claude Code session to a new working directory and keeps the conversation. You do not need to type the whole path: entering part of one brings up matching directory suggestions, and pressing `Tab` accepts a suggestion. It is distinct from `/add-dir`, which adds a working directory for file access.

```
/cd ../api-server
```